**Email to a new teammate: why your Claude model call mentions retention**

Hi Tomás,

You forwarded this Claude API response, a 400 `invalid_request_error`:

```text
In order to access this model, your organization or workspace must have data retention enabled.
```

Certain Claude models can be used only with 30-day data retention. Our organization has a legacy zero data retention arrangement, called Legacy ZDR, and this message appears when that arrangement does not extend to the model being called.

The direct route is to make the call from a workspace that has 30-day retention turned on. Before you request that for our shared workspace, note its breadth: the setting governs that workspace's requests to all models, including ones that never needed it.

If we decide to stay on zero data retention, there are three possibilities:

1. **Pick another model.** Claude Opus 5.5 has no retention requirement.
2. **Look into Legacy ZDR eligibility.** If the model you want is Claude Opus 5.6, we can find out whether our organization can become eligible for it under Legacy ZDR.
3. **Enterprise Frontier Safeguards.** This also preserves zero data retention, but it is open only to organizations that qualify.

One more thing, in case you try a Claude Mythos model next. The retention problem looks different there: you get a 404 `not_found_error` in place of the 400. That status is ambiguous, since it also appears when we simply have no access to the model. Ask our account team to confirm access first, and only afterward consider enabling retention.

Tell me which model you need and I'll take it from there.

Ana